**SKILL.md structure in the Zoom plugin**

A SKILL.md file in the partner-built Zoom plugin (anthropics/knowledge-work-plugins) opens with YAML frontmatter, the block between two `---` lines. According to the plugin's contribution guide, that block holds a `name` and a `description` of 1-3 sentences that includes when to use the skill. A title heading follows, and then content written to the template in PLAN.md.

```markdown
---
name: skill-name
description: |
  Brief description (1-3 sentences).
  Include when to use this skill.
---

# Skill Title

[Content following the template in PLAN.md]
```